A cloud architect at a regional logistics firm has been asked whether one provider can host the company's ordinary systems and also support its new AI work. He would like a real example to show his manager.

Perplexity, the conversational answer engine, is one such example. Anthropic's customer story says Perplexity's infrastructure is built on AWS, and it describes two kinds of use. The first is core foundational cloud services, with databases and container services given as examples. The second is infrastructure for AI development, which Perplexity gets through Amazon Bedrock. In the architect's terms, Perplexity runs its everyday back-end services and its AI development on the same provider, AWS, with Amazon Bedrock covering the AI side.